Zoho Sign's MCP connector, available in the Claude marketplace for managing electronic signatures through an AI assistant, has two capabilities that its listing ties to a condition. It can automate signing workflows, and it can monitor the status of documents. The listing makes both dependent on the connector having the required permissions.